`webinar.rtms_started` and `webinar.rtms_stopped` are the Zoom Realtime Media Streams (RTMS) webhook events for Zoom webinars, used with a General App. Their payload ID is `meeting_uuid`, the same field that meetings use. The `zoom-rtms` skill in the partner-built Zoom plugin for Claude flags this with the note "(same!)" in its table of supported products.